**Every auto mode action denied after a token expired**

On Claude Code versions earlier than v2.1.216, a stale login could block auto mode: when the OAuth token had expired, or another session had rotated it, all classifier requests failed. Each checked action was denied with the message that the classifier model was temporarily unavailable, and this lasted until a token refresh. From v2.1.216 on, Claude Code handles the case itself. It responds to the failed classifier request with an automatic token refresh followed by a single retry.